`invalid_request_error` is the error type that the Claude Messages API returns, with status 400, when a request includes the web search tool but the organization has web search disabled. The message says that web search is not enabled. The cause is an administrator's choice in the Claude Console at platform.claude.com/settings/capabilities. The request as a whole fails, so the problem is not reported as an error code inside a search result.